An administrator who writes `acme-corp/tools-*` in a Claude Code `github` marketplace entry, hoping to match repositories by prefix, gets no match at all. The same happens with `*/plugins` and with `*` alone: Claude Code treats each as invalid and ignores the entry. The valid pattern replaces the complete repository name after a named owner, for example `acme-corp/*`. That pattern is the owner wildcard, available in `strictKnownMarketplaces` and `blockedMarketplaces` starting with Claude Code v2.1.223.